The CNA TAIWAN NEWS connector, which links Claude to the database of Taiwan's CNA (中央社), describes the size of its holdings in its Claude marketplace listing. By that listing's account, the data comes from more than four million news releases, over forty thousand world yearbook entries and more than three million news photos. Each of these figures is stated as a lower bound, not an exact count.